**Typing while Claude Code shows a prompt**

Someone writing a message in VS Code can carry on typing when Claude Code shows a permission prompt or a question, because the keyboard stays in the message box. Typing also matters when a plan is waiting with "Yes" selected: Claude receives the text as feedback. That second behavior is part of plan approval, and both arrived on December 9, 2026, in Claude Code 2.1.341.